EFS platform status on Amazon Bedrock, which lets a company offer Enterprise Frontier Safeguards to the customers it serves Claude to, has five requirements:

- An AWS account for customers' traffic. It must not have EFS for the company's own traffic or zero data retention.
- An AWS role whose permissions include `sts:GetWebIdentityToken` and `sts:TagGetWebIdentityToken`.
- AWS CLI 2.42.0 or later.
- An Anthropic organization, with the `ant` CLI signed in as an Organization Admin.
- Permission to apply as a platform, from the company's Anthropic and AWS account teams.